A proxy or certificate value placed in the `env` block of a settings file can have no effect, depending on where Claude Code runs. The affected names are the proxy variables plus `NODE_EXTRA_CA_CERTS`, `NODE_TLS_REJECT_UNAUTHORIZED`, `CLAUDE_CODE_OAUTH_SCOPES`, `CLAUDE_CODE_CLIENT_CERT`, `CLAUDE_CODE_CLIENT_KEY` and `CLAUDE_CODE_CLIENT_KEY_PASSPHRASE`. Claude Code disregards all of them from that block, no matter where the session was launched, when the session is an Anthropic-hosted cloud session.